Hand-tuned sampling and a fixed thinking allowance are two controls that Claude API code loses on certain models. Sampling parameters are gone on Claude Opus 4.7 and Claude Opus 4.8, where adaptive is the only thinking mode. On Claude Sonnet 5 a non-default sampling value is rejected, and under API version `2026-10-21` so is every value. The thinking allowance is the manual `budget_tokens` setting, which all three models have removed.